`seen.clear(); calls.clear(); states.clear(); done = false;` is the reset that the TypeScript reference custom tool loop for Claude Managed Agents (beta) performs on every connection. It empties the record of handled event IDs, the known tool calls and their states. The loop then rebuilds them by passing the whole history of the session through its event handler, `track`. A restart works the same way, so a custom tool (one the client executes) that was running when the process died runs again and must be safe to repeat.

```typescript
// sessions = client.withOptions({ maxRetries: 10 }).beta.sessions
seen.clear();
calls.clear();
states.clear();
done = false;
for await (const event of sessions.events.list(session.id)) track(event);
```